**CiteLLM: Citations for Answers Drawn from PDFs**

CiteLLM is a connector listed in the Claude marketplace on claude.com, where an "Add to Claude" button lets a user add it. Its tagline is "The verification layer for answers from your PDFs." Verification here means checking an answer against the place in the document that supports it.

The central element is the citation, a pointer from an answer back to its origin. According to CiteLLM's listing, every answer to a question that a user asks Claude about a PDF comes with a precise citation, made up of the page and the passage that the answer came from. That passage is highlighted in an interactive viewer. The listing gives three examples of such questions: figures from a 10-K, a clause in a contract, and the key points of a report.

Inside the viewer, each answer works as a link. Clicking any answer jumps to the spot in the PDF that it came from. CiteLLM says that this lets the user verify an answer in seconds instead of searching the document.

Calculated figures get additional treatment. A number that was computed from other numbers is shown with its formula, and each input to that formula is highlighted. A reader checking such a figure can therefore see both the calculation and the values that went into it.

As CiteLLM describes it, then, an answer carries a highlighted page and passage, and a calculated figure also displays a formula with highlighted inputs.